Before a .NET project can send anything to the Claude API, it needs a reference to the official C# SDK and an import for the client class. The reference comes from a single CLI command. The import names the namespace that holds the client. Both use the same word: the command is `dotnet add package Anthropic`, the directive is `using Anthropic;`, and the class that the directive brings into scope is `AnthropicClient`.

```bash
dotnet add package Anthropic
```

```csharp
using Anthropic;   // AnthropicClient lives here
```